**Finding the cause of a #REF! error and the missing value**

A deleted cell reference was the cause of a #REF! error in cell E15 on the Headcount tab of an HR planning workbook, and the pattern in neighboring cells indicated what value belonged there. Both findings came from Claude for Excel in a Claude Academy tutorial on headcount planning, after the user named the cell and tab and asked what was causing the error and whether Claude could fix it. This spreadsheet sidebar is included with every paid plan.